**Why prompts bloat during iterative tuning**

Round after round of editing against an eval tends to leave the prompt of a Claude-powered app layered with advice too vague to be proven wrong. Those lines add to the token count and weaken the effect of the instructions doing real work. Preventing the accumulation takes a cleanup in every hill-climbing round, which is known as the de-fluff pass.